The Analytics APIs provide plugin and skill usage reporting for Claude Enterprise, covering which plugins and skills members use and how often. That reporting is separate from the Plugins API, whose job is management: taking inventory, publishing plugins and versions, choosing the version members are served, controlling who can use each plugin, downloading files for review, and checking a Git marketplace before connecting it.